**Q: Agent workflow is built. How do we roll it out across the codebase?**

Start small and go all the way through. In Step 6 of the process in Anthropic's guide "How to prepare for AI-driven code modernization projects," titled "Run the modernization," the team first completes the modernization end to end on a small part of the codebase. End to end includes reviewing the changes and landing them through the promotion policy, which is the tiered review path agreed in advance for getting certified changes into production. Whatever doesn't work gets fixed while fixing it is still cheap. The team repeats this process until it is confident, and only then scales to the full codebase.